The widget-templates reference of the `build-mcp-app` skill, in the `mcp-server-dev` plugin, advises building the ext-apps bundle once per server startup, or at build time. The bundle is the `@modelcontextprotocol/ext-apps/app-with-deps` file rewritten to expose `globalThis.ExtApps`. Once it exists, the same `bundle` string should be reused across all widget templates, each of which receives it at its `/*__EXT_APPS_BUNDLE__*/` placeholder.